The Zoom plugin's Meeting SDK triage intake, a checklist in the partner-built Zoom plugin for Claude, says to ask a web developer explicitly whether they are using Client View or Component View. These are the Zoom Meeting SDK's two web views: Client View uses `ZoomMtg.*` and Component View uses `ZoomMtgEmbedded.createClient()`. The intake notes that the two have different APIs and different customization limitations.